Greater depth is valuable to students who already have some experience, and an educator can offer it by concentrating on just one competency of the AI Fluency Framework, for example Description, instead of stepping through all four. Among the four teaching options in Claude Academy's course on teaching AI Fluency, this single-competency deep dive is the focused approach.